**True or false? Five claims about the Anthropic Ruby SDK**

**1. "The client is threadsafe, so I can fork whenever I like."** False. Thread safety does hold for `Anthropic::Client` instances, but fork safety depends on timing: no HTTP request may be in flight when the process forks.

**2. "If the client is threadsafe, every SDK object is."** False. The other classes have no locks guarding their underlying data structures, unless otherwise specified.

**3. "Tracing calls to Claude starts with registering a tracer provider."** True. Once the application has registered an OpenTelemetry tracer provider, the SDK produces one span, a trace record of an operation, for every request that it sends.

**4. "Calling an undocumented endpoint costs me authentication and retries."** False. The client's `request` method retains both:

```ruby
anthropic = Anthropic::Client.new
response = anthropic.request(
  method: :post,
  path: '/undocumented/endpoint',
  query: {"dog": "woof"},
  headers: {"useful-header": "interesting-value"},
  body: {"hello": "world"}
)
```

**5. "One class and one AWS gem cover Amazon Bedrock."** False. There are two pairings. The `bedrock-mantle` endpoint takes `Anthropic::BedrockMantleClient` with the `aws-sdk-core` gem. The `InvokeModel` API on the `bedrock-runtime` endpoint takes `Anthropic::BedrockClient` with the `aws-sdk-bedrockruntime` gem.

A related belief concerns releases: that better type signatures must wait for a major version. The package does follow SemVer (semantic versioning) conventions, yet it counts improvements to its `*.rbi` and `*.rbs` type definitions, which play no part at runtime, as non-breaking changes.